Priya runs a three-person research lab where she works on a MacBook, her postdoc uses a Windows laptop, and a graduate student lives on Linux. She has written a small local program that lets an AI assistant query the lab's sample database, and she wants all three of them to try it in the same desktop app so that they can compare notes.

Claude Desktop fits, because it is available on macOS, Windows, and Linux. It acts as a client for the Model Context Protocol (MCP), meaning it is an application that connects to MCP servers such as Priya's program. Claude Desktop is only one of many MCP clients, so her server is not tied to it. If a colleague prefers another MCP client, most clients expose their own logs and connection state, and that client's documentation explains how to reach them.